Writing a small HTTP wrapper for his team's admin tooling, Kwame has to decide which extra headers to attach when it reads one of the service secrets a Claude Tag Bundle holds.

The beta Get Bundle Credential endpoint of the Claude API, `GET /v1/organizations/claude_tag/bundles/{bundle_id}/credentials/{credential_id}`, accepts two headers, and both are marked optional. `anthropic-version` is a string. `anthropic-beta` is an array of AnthropicBeta values. Anthropic's example request sends both, with these values:

```
anthropic-version: 2026-10-21
anthropic-beta: experimental-claude-tag-2026-10-21
```

Kwame gives his wrapper a string setting for the version and a list setting for the beta values, then fills them with the values above so that his requests match the example.